A CFO and tax counsel weighing an employer of record (EOR) against a legal entity need answers on four points: the preferred EOR provider and whether its local compliance record has been vetted; the risks to employees on the EOR in a later conversion to an entity; whether any roles with permanent establishment (PE) risk create a taxable permanent establishment and shift the entity timeline; and the headcount at which an entity becomes more cost-effective, given markup, setup costs and ongoing compliance burden. Anthropic's `international-expansion` skill, in the claude-for-legal employment-legal plugin, drafts these questions.